A student with time for only a handful of cards might say "let's do 5 cards on Contracts", or type `/law-student:session Contracts 5 --flashcards`. The order is then earlier misses ahead of due cards, and due cards ahead of new ones, informed by the subject's past results under `session_history` in `study-plan.yaml` when that file is present. Each card goes through the `--drill` routine singly. This short format is `--session <n>`, a mode of the law-student flashcards skill in anthropics/claude-for-legal.